Lukas, a contractor wiring Claude to a hosted browser service, opens a new file for his driver and gets stuck on the first lines. He is unsure which part of the package holds the base class and which holds the input types.

A driver for the beta browser toolset (`browser_toolset_20260801`) in the Anthropic TypeScript SDK imports from two paths. The base class and its helper types come from `@anthropic-ai/sdk/helpers/beta/toolsets`. The generated types, such as `BetaBrowserNavigateInput`, come from `@anthropic-ai/sdk/resources/beta`:

```ts
import {
  BetaAbstractBrowserToolset20260801,
  type BetaBrowserToolsetOptions,
  type BetaToolsetCallContext,
} from '@anthropic-ai/sdk/helpers/beta/toolsets';
import type * as Beta from '@anthropic-ai/sdk/resources/beta';
```

`BetaAbstractBrowserToolset20260801` is the class he extends, `BetaBrowserToolsetOptions` types the constructor options, and `BetaToolsetCallContext` types the `ctx` argument of each member. With the namespace import, an input type is written as `Beta.BetaBrowserNavigateInput`.